**Proof and review are separate requirements**

Owners of a live Sign in with Claude app (the feature is in beta, and its behavior can change) face two distinct questions whenever they edit the OAuth app in the Claude Console. The first concerns *proof*: has the organization shown, with a DNS TXT record, that it controls the domain involved? The second concerns *review*: does the edit go to Anthropic for approval? An edit can need proof without starting a review.

Redirect URIs, the addresses that the browser returns to after sign-in, show this clearly. With no review in progress, the possible edits fall into three groups.

*Neither proof nor review.* Adding a URI on `localhost`, `127.0.0.1`, or `[::1]` asks nothing of you. Deleting URIs and changing their order are treated the same way.

*Proof without review.* A new URI under the same proven domain as the homepage, or as a redirect URI that is already registered, starts no review. The new URI and the homepage must nevertheless each be on a proven domain.

*Proof and review.* A new URI on any other domain is the one redirect URI edit that returns a live app to review. Here too, both the new URI and the homepage must be on a proven domain.

The homepage also governs changes beyond redirect URIs. A new name, logo, or homepage sends a live app back to review, and sending a change for review requires a homepage on a proven domain. The exception is a change that only removes the homepage or the logo. Removing the homepage has its own cost: taking away its hostname limits sign-in to the app's test users.